**Q: For `browser_toolset_20260801` in the Claude beta Messages API, I believe the configs object needs an entry for every tool, and a misspelled key just gets ignored. True?**

Neither part holds. In `BetaBrowserToolsetConfigs`, the per-member configuration for `browser_toolset_20260801`, each member tool's field is optional. Every member is an accepted key, and wherever a member's key is absent, that member's defaults apply. Unknown keys are rejected rather than ignored, because the set of fields is the complete member set for that toolset version. A misspelled name matches no member and counts as an unknown key. The valid keys are the member names, the same names that appear on the members' `tool_use` blocks.